The owner of a small bicycle repair shop filmed himself explaining how to fix a flat tire. The take has long pauses, he stands off to one side of the frame, and he wants on-screen text for viewers who watch with the sound off. He wonders what the steps would be to handle all this through a chat.

The Claude marketplace listing for the AI Producer by OpusClip plugin describes the sequence. First, he uploads the footage. Next, he directs the edit in chat, where the listing names four things a user can direct: cuts, captions, reframing and motion graphics. In his case, cuts address the pauses, reframing addresses his position in the shot, and captions supply the on-screen text. Last, he opens the AI Producer preview, where he can either refine the video or export it.